To keep a year from appearing with a comma in it, as in 2,024, the years in an Excel data pack are held in text format or in a custom format. They should then read in forms such as 2022, 2023A and 2024E. This handling of year labels is Rule 4 among the essential rules of datapack-builder, the skill that guides Claude through building standardized financial workbooks in Anthropic's Investment Banking plugin.